**Suppose a call comes in for `find`, and my driver never defined it. Should I expect a crash?**

No crash. A driver for Claude's browser use tool is a subclass of `BetaAbstractBrowserToolset20260801`, which is in beta in the Python and TypeScript SDKs. Any member (browser action) that the subclass doesn't implement is sent to the API as disabled. If Claude calls it regardless, the SDK answers with an error and the run keeps going. Note that a class which overrides `execute` is treated differently: the SDK counts all members as implemented, so Claude is offered every member that's on by default. In that case, disable the unsupported ones with `configs`.